**Q: Our self-hosted Claude Code runner is on a host with forced login. Is there a way to let `claude -p` commands in its sessions use `--nested-model-access`?**

Yes, with the managed setting `allowNestedModelAccessUnderForceLogin`. It is a Boolean, unset by default, and requires Claude Code v2.1.327 or later. It lets `claude -p` commands in a self-hosted runner's sessions use `--nested-model-access` on a host whose managed settings set `forceLoginOrgUUID`, or set `forceLoginMethod` to `"claudeai"`.

Set it on runner hosts only. Any program on the machine can pose as the runner, so once the key is `true`, `forceLoginOrgUUID` and `forceLoginMethod` aren't a security boundary on that host.